**Does zero data retention cover Agent Skills?**

*I assumed a zero data retention (ZDR) arrangement applies to anything sent to the Messages endpoint, including requests that use Skills. Is that right?*

No. Agent Skills are not eligible for zero data retention. Skill definitions and execution data are retained under Anthropic's standard data retention policy. Two endpoints are affected: `/v1/skills`, and `/v1/messages` when the request uses `skills`. The second one is where your assumption fails, because sending a request through the Messages API does not make its use of Skills eligible for ZDR. When you list which calls in your application fall under the arrangement, treat both Skills API calls and Skill-enabled message requests as outside it.